**Global instructions (Claude Cowork)**

**Global instructions** are standing instructions for your whole account, and they apply to all Claude Cowork sessions. They spare you from restating preferences, conventions, or background each time. To set them:

1. Go to **Settings > Cowork** at claude.ai/settings/cowork.
2. Click **Edit** next to **Global instructions**.
3. Type your instructions and click **Save**.

Instructions meant for a single folder go in a `CLAUDE.md` file instead.